# Pair-programming transcript: steering a Ruby agent after its first turn

Two developers are adjusting a weather agent built on the Ruby SDK's tool runner (beta), the helper that runs Claude's tool loop. Their `runner` came from `client.beta.messages.tool_runner` with `model: Anthropic::Model::CLAUDE_OPUS_5_6` and `max_tokens: 1024`.

```ruby
message = runner.next_message
runner.feed_messages({role: "user", content: "Also check Boston."})
runner.params.update(max_tokens: 2048)
runner.run_until_finished
```

**Ana:** Do I append the first turn myself before feeding the follow-up?

**Ben:** No. By the time `next_message` returns, the runner has put the assistant message and the tool result into `runner.params[:messages]`. Keep the argument to `feed_messages` unwrapped, since it takes a splat and not an array.

**Ana:** Raising `max_tokens` partway through is allowed?

**Ben:** Yes, the output token limit can change during the loop, and `params.update` does it in place. Depending on the SDK, a runner also lets you append messages, retry a turn, or edit a tool result that hasn't been sent yet. To shorten the history, we would compact it.

**Ana:** I also want different instructions from turn two onward. Can I overwrite the system prompt?

**Ben:** Avoid that. On a model with preserved thinking, editing the system prompt, the tools, or an earlier message invalidates the thinking blocks after the edit, and the next request can get a 400.

**Ana:** We didn't ask for thinking.

**Ben:** The error can occur anyway. And if the runner is on a message thread, its default where threads are available, the system prompt can't be edited at all.

**Ana:** What is the supported route?

**Ben:** First check that the model supports mid-conversation system messages and tool changes. If it does, take over the message history and append a system message after that turn's tool results.